**Q: My sync job polls the Compliance API for new Claude projects and uses the newest `created_at` it has seen as the next starting point. Since results are sorted by creation time, that can't miss anything, right?**

It can miss projects. When you poll `GET /v1/compliance/apps/projects` (List projects) with `created_at.gte` or `created_at.gt`, a newly created project can appear behind projects that were already returned. A window that starts at the newest timestamp you have seen would skip it.

Start each polling window well before the previous poll began, so that consecutive windows overlap. The overlap returns some projects more than once, so deduplicate the results by `id`, comparing identifiers as whole strings. Separately, a project can also join the list with earlier timestamps, and listing those requires a request with the time filters omitted.